**What changes in the running summary at ESC_ROUND in math-proof's siege skill?**

From round ESC_ROUND on, `/math-proof:siege` gives its judge, the sub-agent that plans each round and rewrites the running summary, four further rules: (i) Standing results, (ii) Dead ends, (iii) The chain and the missing statement, and (iv) Progress test. An order of work comes with them. Rule (iii) asks the judge for mathematics of its own, so it is told to write the summary file first, with the carried-forward material and rules (i)–(ii), and to extend the file after working out (iii). The reason given is that "a message spent only thinking can be cut off and what was not written is lost."